Anthropic-schema client tools in the Claude API, such as `bash`, `text_editor`, `computer` and `browser`, do not move execution to Anthropic. The developer's application still receives a `tool_use` block, runs the operation and sends back a `tool_result`. Their benefit lies elsewhere: the schema is trained-in, meaning Claude was optimized on these exact tool signatures, so Claude calls the tool reliably.